**Q: One of our repos in Claude Security is suddenly being scanned on a different branch. Is there any audit trail for who changed that?**

Yes. The Claude Compliance API activity feed, read with GET `/v1/compliance/activities`, logs a `claude_security_scan_project_asset_updated` activity (the `ClaudeSecurityScanProjectAssetUpdated` object) when a repository's scan settings, such as its branch or directories, are changed inside a Claude Security scan project.

Four fields are always present:

- `actor`: who or what made the change
- `asset_id`: the repository's asset ID
- `scan_project_id`: the scan project that holds the repository, for example "spj_..."
- `workspace_id`: the workspace

To list only these events, filter by type:

```
GET /v1/compliance/activities?activity_types[]=claude_security_scan_project_asset_updated
```